**Q: My pipeline runs plain `cosign verify` on the Claude Enterprise MCP tunnel artifacts. A reviewer says that's half the job. What's missing?**

The provenance check is missing. The Helm chart and both images each need `cosign verify` for the signature and `cosign verify-attestation --type slsaprovenance1` for the provenance, with the same identity and issuer. Run this in bash or zsh with cosign 3 or later, using digests from the MCP tunnel releases page:

```bash
(
  set -- \
    --certificate-identity-regexp '^https://github\.com/anthropics/(mcp-gateway|tunnel)/\.github/workflows/publish\.yml@refs/heads/main$' \
    --certificate-oidc-issuer https://token.actions.githubusercontent.com
  for REF in \
    us-docker.pkg.dev/anthropic-public-registry/charts/tunnel@<chart-digest> \
    us-docker.pkg.dev/anthropic-public-registry/images/tunnel-gateway@<gateway-digest> \
    us-docker.pkg.dev/anthropic-public-registry/images/tunnel-client@<client-digest>
  do
    cosign verify "$@" "$REF" > /dev/null &&
      cosign verify-attestation --type slsaprovenance1 "$@" "$REF" > /dev/null &&
      echo "Verified $REF" || exit 1
  done
)
```

The loop prints `Verified` with the reference for each artifact that passes both checks, and it exits at the first failure. With fewer than three `Verified` lines, don't deploy the release.